A developer at a property-management firm is drawing up a list of who can put files into the Amazon S3 bucket that holds the firm's retained Claude data. She wants to know whether the role that saves the data could also fetch or remove it.

In the Enterprise Frontier Safeguards (EFS) CloudFormation template, that job belongs to `anthropic-efs-${RoleDigest}-ingest`, where `RoleDigest` is the stack's 20-character name component. Its `WriteSlabAndMedia` statement allows:

```yaml
Action: ["s3:PutObject", "s3:AbortMultipartUpload", "s3:ListMultipartUploadParts"]
```

The resources are `slab/*`, `media/*`, `safeguards-data/slab/*` and `safeguards-data/media/*`. A second statement, `EncryptThroughS3`, grants `kms:GenerateDataKey` and `kms:Decrypt` on the bucket's key, usable only through S3.

The policy holds no `s3:GetObject` and no delete action, so she can record the ingest role as having no grant to get or delete objects. The `kms:Decrypt` permission applies to the key and adds no S3 read. Reading is granted to other roles, such as `-read`.